Nothing fired on the error dashboard of a ski-rental chatbot on Saturday, though a server-side fallback sent several Claude Sonnet 5.5 conversations to Claude Sonnet 5. The developer had set `prefix_mismatch_behavior` to `"error"` and expected any loss of reasoning to show up as failures.

For preserved thinking that fallback is a downgrade. Claude Sonnet 5 does not read Claude Sonnet 5.5's thinking blocks, the reasoning replayed from earlier turns, so the API leaves them out and returns 200 in both `"error"` and `"drop_block"` modes. `"error"` makes history edits loud; it does not cover model switches.

To see these cases, turn on the preserved-thinking beta header and count entries of this shape:

```
{"type": "thinking_dropped", "reason": "model_binding_mismatch", "path": ...}
```

The blocks stay in the client's history.